After changing a prompt or fixing message formatting, a developer needs evidence that Claude now requests multiple tools per response. One number supplies it. Suppose a Claude API run yields six responses that call tools, each with a single call: the average is exactly 1.0, so nothing was called in parallel. Anything higher means that at least one response held several calls. The measure is the average count of `tool_use` blocks per response, taken only over responses having one or more of them.